After updating Claude Code, Jonas, a game developer working in VS Code, notices fewer approval prompts. At one point an action is blocked without any question to him.

He is seeing the Auto permission mode. A permission mode sets what Claude can do without asking, and in Auto a classifier reviews most actions in the background and blocks the risky ones instead of asking you.

Whether a session begins in Auto depends on version and plan. With Claude Code v2.1.283 or later, Auto is the built-in starting permission mode for interactive terminal and VS Code sessions. On earlier versions, it is the built-in starting mode only on Pro, Max, Ultra and Team plans. If Jonas prefers to approve each file edit and shell command himself, he can choose Manual mode instead.